**`Notification`, `SubagentStart` and `PermissionRequest` hook events**

`Notification`, `SubagentStart` and `PermissionRequest` are hook events, the points at which a developer's hook callback can run, and version 0.1.29 of the Python Claude Agent SDK added all three. Each came with an input type and an output type:

- `Notification` handles notification events, with `NotificationHookInput` and `NotificationHookSpecificOutput`.
- `SubagentStart` handles subagent startup, with `SubagentStartHookInput` and `SubagentStartHookSpecificOutput`.
- `PermissionRequest` handles permission requests, with `PermissionRequestHookInput` and `PermissionRequestHookSpecificOutput`.